**Choosing an exit condition for a deployment check**

"Loop until the newest version is the served one" is an unsafe exit condition for a Claude Enterprise Plugins API integration. A version stored pending its content scan might never reach members, for instance after a failed scan or when an upload cancels the wait, and `served_version_id` should not be polled for a match with `latest_version_id`. With scanning on, such a version is served only once its scan reads `completed` with `pass` or `warn`, normally with no manual choice. The field that reports this is the version's `content_scan`.